Dynamic workflows are a Claude Managed Agents feature that lets one agent run many agents in phases. The phased work executes as a workflow run, which proceeds in the background. The feature suits large jobs, for example processing hundreds of documents or drawing on many sources. It is part of the multi-agent capabilities of Managed Agents and is configured through the `multiagent` field on the agent.